**Why a second session waits, and how to run sessions side by side**

A QA engineer created two Managed Agents sessions in quick succession against the `docker/` self-hosted sandbox demo from anthropics/claude-quickstarts. Only one container came up, and it lingered after the agent was done.

Both observations are expected in the poller demos. Sixty seconds after the agent finishes, the log shows this line and the container exits:

```
session idle after end_turn ...; stopping
```

One poller serves one session at a time. The poller hands each claimed session to the `on-work.sh` script, and the `ant` CLI stops a work item when that script returns. The script therefore stays attached to the container for as long as it runs.

To run sessions concurrently, she starts more `start.sh` processes, since each one adds a poller that can serve its own session.